**New to this. If a bug in my code garbles the end customer's ID, what happens to the request on Claude Models on Google Cloud (Google managed)? Does it go through without the ID?**

The request is rejected. Claude Models on Google Cloud (Google managed) answers with a `400` when the user profile ID on a request is malformed. That ID, which ties a request to one of your end customers, travels in the `anthropic-user-profile-id` header on this platform and not in the request body, so the header value is what to inspect when debugging. Passing the format check tells you little else: a successful response here doesn't confirm that the ID matches a user profile you created.